Dmitri administers self-hosted runners for Claude Code on Linux. His cleanup script, which fires when a session finishes, launches a log upload in the background and then does some slow tidying. Lately the uploads are cut off on certain hosts whenever the tidying runs long.

His script is a `SessionEnd` hook, and Claude Code 2.1.333 (November 30, 2026) changed its behavior on the self-hosted runner. On some Linux hosts, a `SessionEnd` hook that passes its time limit now also ends the background programs it started. Dmitri has two remedies. He can shorten the hook so that it finishes within its time limit, or he can move the upload and the slow work to the post-session hook.